**Q: Where can my reps actually use Salesforce in Claude?**

Currently in two places: chat and Claude Cowork (web and desktop). Salesforce in Claude is the plugin from Salesforce that brings an organization's Salesforce data and workflows into Claude, and those are the surfaces where it works today.

Keep in mind that the plugin is a beta. It's open to all paid Claude plans, but your organization must be approved by Salesforce through its beta sign-up, and your admins must finish enabling the plugin and connecting Salesforce. After that, reps can turn the plugin on and use it in chat or in Cowork.